Removing a connection in the console cuts off Claude Tag's Federated agent access. Claude stops using a removed gateway at once, and a removed cloud role or authorization server within about a minute. Credentials already issued keep their lifetimes:

| Credential | Lifetime |
| :- | :- |
| Identity token | 10 minutes from issue |
| Exchanged AWS credentials | 1 hour, the role session length |
| Exchanged Google Cloud credential | As long as Google Cloud issued it for |
| Authorization server access token | The `expires_in` your server returned |